The cobrowse-sdk skill of the Zoom plugin, found in the partner-built section of Anthropic's knowledge-work-plugins GitHub repository, describes the typical lifecycle of a Zoom Cobrowse SDK session as five steps. First, the SDK is initialized on the customer page and on the agent page. Second, role-specific JWT tokens are generated. Third, the customer starts a session and receives a PIN. Fourth, the agent joins using that PIN. Fifth, session events track the connected, disconnected and end states. The skill presents this sequence as the typical flow.